# Questions about unanswered MCP elicitation requests in Claude

These answers are for remote Model Context Protocol (MCP) servers on specification version 2026-07-28 that use elicitation, a form or link that asks the person using Claude for input during a tool call.

**How does a server know whether to ask?**
It reads `params._meta["io.modelcontextprotocol/clientCapabilities"]` on each `tools/call`, where Claude lists the request kinds it can take. The list can change between calls. With no `elicitation` in it, the server returns an ordinary result describing what's missing and doesn't ask.

**If `elicitation` is declared, will someone see the request?**
Not necessarily. The capability signals when to hold back and makes no promise of a viewer.

**Where is an answer unlikely?**
Nobody is present in non-interactive mode (`claude -p`) or in scheduled or unattended runs. Requests also shouldn't be expected in Cowork where it's separate from chat.

**What does an unshown request look like from the server?**
Either the capability is absent, `cancel` or `decline` returns immediately, `cancel` returns when the tool call times out, or a second call never arrives. Claude can also cancel without displaying anything when earlier requests went unanswered while it was answering the same message from the person.

**What should follow a `cancel`?**
An ordinary result saying that the request wasn't answered, so Claude can pass that on to the person.

**Can the server stall with an empty `input_required` result?**
No. A result with no `inputRequests` and no upload targets makes Claude call again at once. Every such call uses up a round, which is one `input_required` result together with the call that answers it.